`programs.efs.status` should be tracked on a schedule for every end customer a platform marked for zero data retention (ZDR), which shares its mark with Enterprise Frontier Safeguards (EFS). Anthropic can decline or withdraw ZDR for a marked customer, and the workspace for ZDR traffic might go on serving that customer without returning an error. The field doesn't show every refusal, so the platform also stops ZDR any time Anthropic tells it to.